A woman who runs a small candle shop online keeps her email marketing in Klaviyo. Every Monday she wants to know how things went and what to send next, and she would rather ask in plain sentences than click through screens.

The Claude marketplace lists a plugin named Klaviyo for this kind of work. Its tagline reads "Report, strategize & create with real-time Klaviyo data". The listing says that users can "Chat directly with Klaviyo to report, strategize, and launch faster." Those words match her Monday routine: reporting on what happened, working out a strategy, and creating and launching the next message.

To start, she opens the listing at claude.com/marketplace/plugins/klaviyo and selects "Add to Claude", a link that opens in a new tab.